**I've run paid campaigns for years. Is the `openai-ads` skill in Markifact's Claude plugin only for pulling reports?**

No, reporting is just one of its uses. The `openai-ads` skill, part of the OpenAI Ads by Markifact plugin in the Claude marketplace, works with OpenAI Ads (ads in ChatGPT) through Markifact. Its description lists OpenAI Ads reports and account audits, along with product feeds, pixels and audiences. It is also used for creating or changing campaigns, ad groups, ads and budgets.

So the same skill can audit an account and then build or edit what runs in it. The plugin's marketplace listing adds a condition on those edits: every change waits for your approval.